**Q: Jamf is a software company, so I assume it was mostly the engineers who took to Claude Cowork?**

That assumption is mistaken, according to Jamf software engineer Nick Benyo. He told Anthropic the biggest surprise was that engineers were not driving the broadest adoption. People across Jamf used Claude Cowork for data blending, analysis and dashboard building, and he called bespoke dashboarding "huge." Tasks that previously required a BI tool or an engineer's help were being done by people themselves in minutes. Benyo said nobody had to teach them how to write a skill or explain what an MCP server is. In his view the barrier to building is not technical skill but knowing what you want and making sense of what comes back.